**I updated my published Claude plugin, so why does the company still have the old version?**

*When I shared it directly with two teammates, they got my edits. I expected the copy in our organization's library to follow along too.*

The two routes handle edits differently. With **Share**, people who have the plugin turned on get your new version. Publishing works version by version: after one version is published to the organization's library, later edits reach the organization only when you publish again. Open the plugin from your plugins list and select **Publish to org** to send the update. Publishing is available on Claude Team and Enterprise plans, subject to the **Publishing** setting an Owner has chosen.